Filling in an architecture write-up for a plant-care chatbot, a developer reaches the line "who decides how prompts and replies are handled and kept?" The chatbot calls Claude in Amazon Bedrock through the `bedrock-mantle` endpoint, and the developer's first instinct is to hunt for an Anthropic retention page.

For this product the answer is on the AWS side. Amazon Bedrock governs data handling and data retention for Claude in Amazon Bedrock. The service runs on AWS-managed infrastructure with zero operator access, meaning Anthropic personnel cannot access the inference infrastructure.

The details are in AWS's "Data protection in Amazon Bedrock" documentation at https://docs.aws.amazon.com/bedrock/latest/userguide/data-protection.html. That page is the reference to cite in the write-up.